Copying a secret into a scratch file has become a daily chore for the developer of a wedding-seating planner. She wants to send a few raw HTTP requests to the Claude API from her laptop, and she assumes that `curl` needs a separate credential from the `ant` command-line tool she already uses.

It doesn't. The credentials created by `ant auth login` also work for `curl` or any other HTTP client. Once she has logged in with the `ant` CLI, she can print the access token of the active profile:

```bash
ant auth print-credentials --access-token
```

That token goes in the `Authorization` header as a bearer token, written `Authorization: Bearer <token>`. The `x-api-key` header is only for API keys, so the token does not belong there. If she later moves these requests into a CI pipeline, Workload Identity Federation is the method to use in that setting.